To prioritize visually in a team planning session and build a shared understanding of tradeoffs, the roadmap-update skill in the Product Management plugin (anthropics/knowledge-work-plugins) has initiatives placed in four quadrants. Low-value, high-effort work is a Money pit: the skill says not to do it and to drop it from the backlog. Low-value, low-effort Fill-ins wait for spare capacity. High-value, high-effort Big bets justify the investment but must be planned and scoped carefully, while high-value, low-effort Quick wins come first. This 2x2 is the Value vs Effort Matrix.